One hour and 24 hours are the two timing figures to plan around when sending Claude bulk asynchronous work. The first is the window in which most batches finish, and the second is the longest processing can take. Both describe the Message Batches API (`POST /v1/messages/batches`), so a pipeline built on it should tolerate a full day's wait even though the usual turnaround is much shorter.